**We're a DoD tenant. Which hosts do I open for the local Microsoft 365 connector in Claude Desktop on 3P, and do I need an Anthropic endpoint for the mail and file traffic?**

DoD deployments use `login.microsoftonline.us` for Microsoft Entra sign-in and `dod-graph.microsoft.us` for Microsoft Graph, matching an `azureCloud` setting of `us-gov-dod`. GCC High deployments (`us-gov-high`) use the same login host with `graph.microsoft.us`. These replace `login.microsoftonline.com` and `graph.microsoft.com`.

The local connector is a server that Claude Desktop runs on each user's device, and it calls Microsoft directly, so Microsoft 365 data needs no egress to any Anthropic host. Devices still need the app's base egress hosts, your tenant's SharePoint and OneDrive hosts for file downloads, and `*.svc.ms` for PDF versions of Office documents.